Jonas, a site reliability engineer, changed one line in `gateway.yaml` so that users would receive all their matching policies, and the Claude apps gateway stopped starting. The same policies had loaded without complaint the day before.

The line was `policy_mode: layered`, which requires Claude Code v2.1.316 or later on every gateway replica. In that mode the gateway refuses to start on some settings, including these two kinds:

- **A `!` negation pattern** in a `Read` or `Edit` rule in any policy's `permissions.deny` or `permissions.ask` list. The `match: {}` catch-all policy is not exempt.
- **A limit on hooks outside the catch-all**: `disableAllHooks`, `allowedHttpHookUrls` or `httpHookAllowedEnvVars` in any policy other than `match: {}`.

Jonas searches every policy for `!` patterns in those rules and removes them. He then takes the three hook settings out of his group policies, since `match: {}` is the only policy exempt from that refusal.